**Making SEO audits consistent across strategists**

Audit quality at one media agency once depended on which strategist ran the SEO audit. Global CEO Dan Gilbert said of the fix, "It doesn't rely on what any one strategist happens to remember on the day." Thousands of iterations by the SEO team and a context layer built from over a decade of agency work went into it. It belongs to a set of dozens of audit skills that each carry their own context layer. Anthropic's case study identifies it as the SEO audit skill that Brainlabs built for Claude.